**Zoom Rooms Calendar: calendar service scopes**

Zoom Rooms Calendar is a group of endpoints in the granular OAuth scopes reference of the partner-built Zoom plugin, kept in Anthropic's knowledge-work-plugins repository. Every endpoint in the group is listed with an `:admin` scope only. Three of them deal with calendar services: one lists them, one starts a sync process and one deletes a service.

```text
List calendar services               zoom_rooms:read:list_calendar_services:admin
Start calendar service sync process  zoom_rooms:update:calendar_service:admin
Delete a calendar service            zoom_rooms:delete:calendar_service:admin
```